**Q: We haven't picked a cloud vendor yet and I'd like to keep the door open. Where can the Claude Messages API actually be called from?**

You have seven platforms to choose from. One is Anthropic's own Claude API. Three belong to the AWS side: Amazon Bedrock, Amazon Bedrock (bedrock-runtime), and Claude Platform on AWS. Two are on Google Cloud: Claude Models on Google Cloud (Anthropic managed) and Claude Models on Google Cloud (Google managed). The seventh is Microsoft Foundry. The Messages API, which gives you direct prompting access to Claude models for custom agent loops and fine-grained control, is stable and listed as Available for all models on every one of the seven.